Complex inputs that span several documents are where prompt order especially pays off. With 20k+ tokens of material sent to current Claude models (Claude 4.6 and later, and Claude Haiku 4.5), moving the question below the documents can raise response quality in tests. The figure is a ceiling: up to 30 percent. A developer comparing an annual report with a competitor analysis would therefore supply both files first and finish the prompt with the query.